Anthropic Sandbox Runtime (srt), a tool for restricting arbitrary processes without a container, enforces its filesystem restrictions at the operating-system level. On macOS it runs `sandbox-exec` with Seatbelt profiles that are generated dynamically and specify the allowed read and write paths. On Linux it relies on `bubblewrap` and bind mounts, marking each directory read-only or read-write according to the configuration.